Listing a separate tool for every desktop action is unnecessary on the Claude API. Capturing the screen (`screenshot`), clicking (`left_click`), entering text (`type`) and magnifying (`zoom`) are four of 17 member tools that arrive together from a single item in the request's `tools` array:

```json
"tools": [
  {"type": "computer_toolset_20260801"}
]
```

That item is the computer use toolset, an Anthropic-defined client toolset whose calls are executed by your application. The model in the request must be one that supports this toolset version.